# Questions and answers: gateway problems across Claude Code surfaces

These answers assume an LLM gateway, an organization's proxy between Claude Code and the model provider.

**The Claude desktop app says `Gateway was unreachable`. What failed?**
At startup the app couldn't reach the base URL in its configuration. Export the URL and token in a shell and test the gateway directly with a one-token request (this form is for a bearer-token gateway):

```bash
curl -sS -w '\n%{http_code}\n' -X POST "$ANTHROPIC_BASE_URL/v1/messages" \
  -H "Authorization: Bearer $ANTHROPIC_AUTH_TOKEN" \
  -H "anthropic-version: 2023-06-01" \
  -H "content-type: application/json" \
  -d '{"model": "claude-sonnet-4-6", "max_tokens": 1, "messages": [{"role": "user", "content": "."}]}'
```

**My gateway is at `localhost`. Why does a desktop app SSH session fail?**
In an SSH session the connection to the gateway originates on the remote machine, so a `localhost` gateway on your own computer is unusable. You can also run the Claude Code CLI on that host and set `ANTHROPIC_BASE_URL` and the gateway credential there.

**Why does Claude Code GitHub Actions ignore my `ANTHROPIC_API_KEY` variable?**
Look for an `anthropic_api_key` input on the step, since it takes precedence over the variable. Delete it, and delete `with` as well when no other inputs remain.

**My TypeScript Agent SDK program lost its gateway variables after I added `options.env`. Why?**
The spawned Claude Code process normally inherits the parent environment, but `options.env` replaces it completely. Spread `process.env` first:

```ts
query({
  prompt: "...",
  options: {
    env: {
      ...process.env,
      ANTHROPIC_BASE_URL: "https://llm-gateway.example.com",
      ANTHROPIC_AUTH_TOKEN: process.env.GATEWAY_KEY,
    },
  },
})
```

**How can I tell what is disabling Remote Control?**
The output of `claude doctor` has a Remote Control section that identifies the current blocker.